International Considerations, a part of the sample REFERENCE.md in the applying-brand-guidelines skill of Anthropic's claude-cookbooks repository, sets date and currency formats for the fictional Acme Corporation. The US date format is Month DD, YYYY (January 15, 2025), the UK format is DD Month YYYY (15 January 2025), and the ISO format is YYYY-MM-DD (2025-01-15). Currency displays as $1,234.56 for USD, €1.234,56 for EUR and £1,234.56 for GBP.